Estimators at a moving company need two different things from Claude: a fresh Word quote for a new customer, or a tweak to one already sent. A single list of steps serves neither well.

A conditional workflow in an Agent Skill (the `SKILL.md` instructions that Claude reads) determines the task type first and then branches, as in Anthropic's document modification example:

```markdown
1. Determine the modification type:
   **Creating new content?** → Follow "Creation workflow" below
   **Editing existing content?** → Follow "Editing workflow" below
2. Creation workflow:
   - Use docx-js library
   - Build document from scratch
   - Export to .docx format
3. Editing workflow:
   - Unpack existing document
   - Modify XML directly
   - Validate after each change
   - Repack when complete
```

New quotes take the creation branch and revisions take the editing branch. If the workflows grow large or complicated with many steps, consider moving them into separate files and telling Claude to read the appropriate one for the current task.